**Q: The Claude API error ends with "or enable thinking." Does that mean I should send `"type": "enabled"`? I'm on Claude Sonnet 5.5.**

No. In the effort errors, both the one about an effort level being unsupported and the one saying effort cannot change, "enable thinking" means adaptive thinking. Drop the `thinking` field, or send:

```json
{"thinking": {"type": "adaptive"}}
```

The other phrase in those messages, "thinking is disabled", is also broader than it sounds. Claude Sonnet 5.5 turns thinking off with `"between_tools"` in place of `"disabled"`, and the wording covers that value too. A Sonnet 5.5 request with `{"type": "between_tools"}` therefore counts as disabled: it can't use `xhigh` or `max` effort, and it can't change effort level through a per-message change.